Mei stores chat history for a gardening advice app in which Claude looks things up online. Her database model assumes that a search outcome is always a list of links, and one stored record that holds an object breaks the loader.

In the Claude Messages API, a `web_search_tool_result` block has a `tool_use_id` prefixed `srvtoolu_` and a `content` field with two possible forms. One is an array of `web_search_result` items, each with `encrypted_content`, `title`, `url` and an optional `page_age`. The other is a single `web_search_tool_result_error` object with an `error_code`. Mei's loader has to accept both and keep `encrypted_content` as a field of each item.

```json
{
  "type": "web_search_tool_result",
  "tool_use_id": "srvtoolu_abc123",
  "content": [
    {
      "type": "web_search_result",
      "encrypted_content": "ENCRYPTED_CONTENT",
      "title": "Pruning roses",
      "url": "https://example.com/roses"
    }
  ]
}
```